**Q: Besides language registries, can a Claude Code cloud session download Kubernetes or HashiCorp tools and reach Datadog by default?**

It can when the cloud environment has **Limited** network access with **Allow package managers** checked, as new environments do. Development tool hosts on the default allowlist include dl.k8s.io (Kubernetes), releases.hashicorp.com (HashiCorp), repo.anaconda.com (Anaconda/Conda), apache.org, eclipse.org and nodejs.org. For monitoring, Datadog is covered by `*.datadoghq.com` and `*.datadoghq.eu`, and Honeycomb by api.honeycomb.io. Content delivery and mirror hosts such as sourceforge.net, packagecloud.io and fonts.googleapis.com are allowed too. Where an organization has the unified HIPAA configuration applied, that configuration's network access rules are the place to check which domains sessions can reach.